Getting named subagents in Claude Code to stop launching as agent team teammates takes one settings change and no restart of the session. Saving a settings file pushes its `env` values into the session already running, and the relevant variable is read afresh at every subagent spawn. The change is to disable the experimental agent teams feature by giving `CLAUDE_CODE_EXPERIMENTAL_AGENT_TEAMS` the value `0`:

```json
{ "env": { "CLAUDE_CODE_EXPERIMENTAL_AGENT_TEAMS": "0" } }
```

Placed in the user `settings.json`, this entry can still be overridden by project, local, `--settings` or managed settings.